One hundred people living with chronic illness took part in a comparison meant to settle which AI model a health app should use. Participants posed genuine health questions and rated the usefulness of each model's reply. Claude Opus came out on top among the models included, and the case study reporting this gives no version number. The test was run by the founders of Juno, an AI health assistant for people with chronic conditions.